# Code review: a tool definition for the Claude Messages API

The definition under review belongs to an assistant at Meridian, a fictional engineering consultancy. The description is cut short in this listing.

```json
{
  "name": "lookup_project_status",
  "description": "Returns current facts about a single Meridian …",
  "input_schema": {
    "type": "object",
    "properties": {
      "project_id": {
        "type": "string",
        "description": "Full Meridian job number in the format MEG-YYYY-NNNN, e.g. MEG-2026-0142."
      },
      "fields": {
        "type": "array",
        "items": {
          "type": "string",
          "enum": ["phase", "status", "lead", "hours", "deadline", "site", "client"]
        },
        "description": "Which fields to return. Omit to return everything."
      }
    },
    "required": ["project_id"]
  },
  "input_examples": [
    {"project_id": "MEG-2026-0142", "fields": ["phase", "status"]},
    {"project_id": "MEG-2024-0233"}
  ]
}
```

**Schema.** `input_schema` is written in JSON Schema, and both parameters carry a name, a type, and their own description. Only `project_id` appears in `required`, so `fields` can be left out. The `enum` limits the items of `fields` to seven strings.

**Examples.** `input_examples` is optional and shows Claude a good input. Both entries include `project_id`, and the `fields` values come from the `enum`. Keep it that way when editing, because an example that isn't valid against `input_schema` makes the API return a 400 error.

**Description.** Among the four parts of a definition, this one does the most. Confirm that the full text has at least three to four sentences, and more for a complex tool.

**Input preparation.** The description is also where Claude can be told how to prepare its inputs. Meridian's full text says that a partial number such as 'the 0142 job' should be normalized to the full MEG-YYYY-NNNN format before calling. It also says to pass `fields` to fetch just what the question needs instead of the whole record.